# Worked example: tracing tool calls in a TypeScript Claude Agent SDK app

An app runs in `default` mode, supplies a `canUseTool` approval callback, registers a hook that returns `allow` for every call, and sets this option:

```typescript
allowedTools: ["Edit"]
```

Claude Code evaluates each tool request in six steps: hooks, deny rules, ask rules, permission mode, allow rules, and `canUseTool`. Any step can decide the call, hand it to the callback, or pass it along.

**Call 1: an edit covered by an ask rule in settings.json.** The hook runs first and returns `allow`. A hook can deny outright, but its `allow` leaves the deny-rule and ask-rule steps in place. No deny rule matches, the ask rule applies, and the callback receives the call.

Now the developer removes the hook.

**Call 2: an ordinary edit with no deny or ask rule.** The call passes through the mode step to the allow rules, which come from the allowed-tools option and settings.json. The `"Edit"` entry matches, and most matching calls are approved, so the callback never sees this one.

**Call 3: a file read inside the working directories.** No rule is needed. The allow step approves it, as it would a read-only Bash command.

Call 2 explains why the app prints `CLAUDE_SDK_CAN_USE_TOOL_SHADOWED`, a warning that some calls can be approved without reaching the callback. Entries that are only a tool name appear after `canUseTool will not be invoked for:`. If the callback already gets every call the developer wants to check, the configuration can stay. Removing `"Edit"` clears the warning, and in `default` mode edits that need approval then reach the callback unless another allow rule matches them.